# Before and After: Four Claude Workflows in Anthropic's Legal Team

Anthropic's guide "How Anthropic's Legal team uses Claude" compares earlier practice with current practice for each of the legal team's workflows. All figures below are Anthropic's own.

| Workflow | Before | With Claude |
|---|---|---|
| Marketing review | Turnaround of two to three days | 24 hours |
| Outside business activity review | Multiple rounds of follow-up with employees | Recommendation arrives with analysis completed |
| Privacy impact assessment (PIA) | Roughly two hours each | Thirty minutes each, end to end |
| Contract redlining | Hours per agreement | Minutes per agreement |

The marketing figure dates from after the Marketing Material Self-Review Tool went live. Lawyers continue to read every blog post, since self-review just removes the obvious issues and leaves their time for judgment calls.

For outside business activity, the conflict-of-interest check on employees' outside roles, reviewers once had to go back to employees repeatedly to surface details. Claude now reads the form, requests more information if needed, and proposes an outcome for the legal team's queue.

The PIA saving comes from drafting. A lawyer can have Claude read prior assessments, apply the standard concerns held in a Skill, and draft a new PIA from that context, which the lawyer then reviews and finalizes.

Redlining involved the time-consuming work of comparing contract versions and recommending fallback language. Claude now compares versions in Google Docs and Microsoft 365, highlights what changed, and recommends wording from the company's commercial playbook. The team also writes skills for specific document types, such as NDAs and third-party vendor agreements.